Whenever the Claude Messages API returns a 429, a museum's audio-guide script generator sleeps for a hard-coded minute and tries again. The developer can't say why the errors happen, or whether a minute is the right pause.

The response holds the answers. Messages API rate limits are measured three ways for each model class: requests per minute (RPM), input tokens per minute (ITPM), and output tokens per minute (OTPM). Going over any one of them produces a 429 error that describes which rate limit was exceeded. Logging that description shows whether the generator is sending too many calls, too much exhibit text, or producing too much narration.

The fixed sleep can go as well. When the 429 response includes a `retry-after` header, its value is the number of seconds to wait before retrying.